**I'm new to Claude Cowork and keep hearing about a "Productivity" plugin. What's actually in it, and would I have to build the daily summary logic myself?**

You wouldn't need to start from zero. The Productivity plugin for Claude Cowork bundles skills for four kinds of routine work: inbox sweeps, daily rundowns, meeting prep and decision logs. For daily summaries, it ships with two skills you invoke as slash commands, `/start` and `/update`. Both come already structured to read your calendar and channels and to rank what matters, so you have a working starting point for a morning briefing and an evening wrap as soon as the plugin is added.